An IT administrator at a Claude Enterprise organization, Greta, wants to script the setup of Claude in her company's Slack channels from Python, and her manager wants related numbers in the regular analytics export.

The Anthropic Python SDK covers this through Claude Tag. Version 2.3.0 (2026-10-23) added Claude Tag endpoints for Claude Enterprise organizations, the plan that Greta's company is on. Version 2.8.0 (2026-11-10) added the `reply_mode` field to Claude Tag Slack channel settings. The same 2.8.0 release added Claude Tag metrics to two analytics reports: the summaries report and the users report. With 2.3.0 she would have the endpoints but not these later additions, so Greta should install 2.8.0 or later to get `reply_mode` and the metrics for her manager.